**Returning a Slack channel to Claude's default reply behavior**

Suppose a channel in Claude Tag stores `mention_only` and should go back to Claude's default behavior. The value to send is `{"type": "automatic"}`. Null is the wrong tool: the beta Claude API refuses it on a channel with a stored mode, and it has no effect on a channel without one. Other Claude Tag settings such as `enabled` and `model` are cleared by null, but a stored `reply_mode` can only be swapped for another mode.

```json
{"settings": {"reply_mode": {"type": "automatic"}}, "slack": {"channel_id": "C0456EFGH", "workspace_id": "T0123ABCD"}}
```